**Design note: outbound traffic from a containerized Claude Code session in auto mode**

*Context.* Claude Code runs in a container on a cluster node, in auto mode, so a classifier model reviews its actions. This note records which network paths are open by default and where to configure exceptions.

*Known destinations.* List trusted domains, buckets, and services in `autoMode.environment`, and sending data to them is allowed. Uploading to a listed bucket qualifies. A destructive or credential operation on that bucket doesn't, because the allowance is for data flow only.

*Per-command hosts.* With the sandbox on, Claude can state on a sandboxed command which hosts the command needs. The classifier reviews command and host list together, and approval opens those hosts for that single command. Turning on `strictAllowlist` or `allowManagedDomainsOnly` removes this path: Claude Code then refuses the command's host list.

*Escaping the container.* From v2.1.257, the defaults block indirect routes to a public host (tunnels, reverse shells, resolver or proxy configuration rewritten to point outside). They block credential requests to the instance-metadata endpoint, such as `169.254.169.254`, and cloud, cluster, or registry calls explicitly authenticated with the machine's own service-account or node identity. Reading host credentials like node certificates or the node's container-registry auth is blocked too, as is connecting to or scanning the underlying node or any sibling container, pod, or VM that Claude didn't start. A deployment that intends to permit one of these describes itself in a Host containment entry in `autoMode.environment`.

*Data inside URLs.* From v2.1.261, Claude is blocked by default from posting or writing a link to a public paste, diagram, or data-sharing service when the URL carries the content. This holds for messages, documents, PR or issue text, and any other place where the link will be opened or fetched, unless you named the service.